**Questions plugin authors ask about eval cases in Claude Code**

*Do I have to write the test cases myself?*
No. Run `claude plugin eval init` at the plugin root, on Claude Code v2.1.269 or later. An interactive session opens in which Claude reads your plugin and asks you to describe a good result. It suggests prompts, some that should trigger the plugin and some that shouldn't, and designs graders (pass/fail checks) for each. After one trial run of the graders, it writes a case directory per prompt under `evals/` and names each directory after its prompt. Exit with `/exit` or Ctrl+D.

*I already have a session open. Must I leave it?*
If that session is at the plugin root, ask Claude there to run `claude plugin eval init`. It runs the command and puts the same questions to you in that conversation.

*Can I reuse my skill-creator cases?*
Not directly. The skill-creator plugin, which helps you iterate on one skill within a Claude Code conversation, stores cases in `evals/evals.json`. It and `claude plugin eval` don't read each other's case files.

*My plugin passes `claude plugin validate`. Is an eval still useful?*
Yes, because the two check different things. Validation finds syntax and schema errors in the plugin's files, whereas `claude plugin eval` tests behavior.

*A grader failed and I can't tell why. Where do I look?*
Open the report that `claude plugin eval` produces. It gives the verdict and explanation of every grader in every run. For `llm` graders, which a judge model scores, it also shows how the judge voted and which excerpt it judged.